# Timeline of INC-142, "deploy-status webhook went dark"

The file `skills/triage/references/deploy-rollout.md` in Anthropic's On-Call Kit (GitHub repository anthropics/oncall-kit) contains a journal-style investigation of a fictional incident, INC-142. It is kept because the shape of the investigation recurs even when the specifics don't.

**Onset.** The channel that announces deploys goes silent while deploys keep landing. No alert exists for feed silence, and a human notices six days in.

**Paper checks.** Everything that should make the webhook work is listed and verified: the webhook URL is in the config template, the receiver endpoint is up, the receiver's auth config lists the deploy system's service account, and the last template apply succeeded. All four pass, yet zero deliveries are observed. The reference calls this table its signature move: when it is all green and the thing still fails, stop re-checking config and read what actually arrives.

**Detour.** A code search reports that the webhook-send call isn't in the file. The tool had mis-detected the file as binary and silently skipped it; a read pinned to a commit SHA shows the call was always present. An hour is lost, and the lesson is to suspect the instrument before the system.

**Fix.** The receiver's access log shows 403 rejections, because calls arrive under a forwarding proxy's identity. The proxy's identity receives a grant limited to the single webhook path, a scope the reference calls "a security decision, not a convenience."

**Verification.** A real deploy is triggered from the true entry point and observed end-to-end into the channel, rather than unit-testing the grant. The matching rule is to verify with the same tools that found the bug.

**Follow-up.** A starter alert is added for more than 24 hours of feed silence while deploys are landing, so a rule catches the next regression.